**MCP: no `title`, show `name`. Always?**

Not for tools. The Model Context Protocol (MCP) schema version 2026-07-28 gives objects such as `ResourceTemplate` a `name` for programmatic use and an optional, human-readable `title` for the user interface. The general rule is that a client displays `name` when `title` is not provided. `Tool` is the one exception: if a tool has no `title` but does have `annotations.title`, the client should give `annotations.title` precedence over `name`. A tool with neither falls back to `name`. If your client uses one shared label function for tools and resource templates, add the `annotations.title` check for tools only.